**Once I pick a goal for a hillclimb on my Claude app, what does that choice actually control? And what happens to the other metrics?**

The goal fixes three things for the rest of the loop, in which the app is edited and a fixed eval is re-run each round. It sets the primary target that the analyzer, which reads transcripts and proposes changes, is pointed at every round. It sets the metric that the stopping condition is phrased against. It also sets the guardrails: every other recorded metric becomes a constraint that must not regress outside noise, and stops being something to improve. With a latency goal, for instance, rounds aim at latency while recorded cost and quality are only protected.